**Checking `claude-desktop-offline.deb` again on the device**

`claude-desktop-offline.deb`, the offline Linux package of Claude Desktop on third-party (3P), needs a second check on the device if other people can change it in transit. On Ubuntu 24.04 or later, copy the `.asc` signature and Anthropic's `key.asc` too, and repeat the `gpg` and `dpkg-deb` checks:

```bash
gpg --import key.asc
gpg --assert-signer 31DDDE24DDFAB679F42D7BD2BAA929FF1A7ECACE \
  --verify claude-desktop-offline.deb.asc claude-desktop-offline.deb
dpkg-deb -f claude-desktop-offline.deb Version Architecture
```

On Ubuntu 22.04, `gpg` is too old. Run `sha256sum` on the verifying computer and on the device, and continue only if the results match. Don't send the first result with the file, because someone who can change the file could change the result too.